Consequential automated decisions, biometric uses and a new AI product launch are the examples that Anthropic's AI Governance plugin gives for its High risk tier, whose placeholder approval path is C-suite or board level. One step down, customer-facing AI, HR use cases and data-heavy tools illustrate the Elevated tier, with legal/privacy review as the placeholder. Internal productivity tools and assistive drafting illustrate Standard, with team or department-head approval. The paths are meant to be filled in per company, in the "Governance tiers" table of the `ai-governance-legal` practice profile template.